**Setup errored but the MCP tunnel still works. Safe to move on? (Claude Enterprise)**

*While replacing our setup-created CA, the setup run failed. Traffic looks fine, and I expect the daily renewal would complain tomorrow if it mattered. Can I continue?*

Stop and fix it. Working traffic proves nothing here, because the proxy goes on serving the certificate it already has until that certificate expires. The daily renewal won't alert you tomorrow either: it stays quiet about the problem until 30 days before that expiry date. A failed setup therefore remains hidden if you carry on.

Correct the setup error, run setup again, and only then proceed with the remaining certificate authority (CA) replacement steps. With the stored CA deleted, nothing can renew the server certificate until setup passes.